With `POST /v1/organizations/invites`, a Claude Enterprise (claude.ai) organization sends an invitation email through the Admin API. The request supplies the person's `email` and a `role`, for which `user` and `managed` are the only accepted values. The returned invite includes `expires_at`, a timestamp that the server assigns. One group of organizations is shut out: those whose identity provider provisions users automatically, by JIT or SCIM, cannot create invites through the API.